`logLevel: "off"` stops the Anthropic TypeScript SDK's log messages but leaves deprecation warnings in place, because those can appear at any log level. When the SDK warns about a deprecated model or a deprecated `thinking` setting, it calls `console.warn`. It does so even if the client was given a custom logger through the `logger` option.

```typescript
const client = new Anthropic({
  logLevel: "off" // deprecation warnings can still appear
});
```